**I live in the terminal. Is there a command for Anthropic organization management?** *And if the job later grows into a real program, do I have to start over with something different?*

The `ant` CLI exposes the Admin API under `ant beta:organization`. It is one of three ways into the same API:

| Route | Entry point |
| --- | --- |
| HTTP | `https://api.anthropic.com/v1/organizations/*` |
| SDK | `client.beta.organization` |
| CLI | `ant beta:organization` |

Moving to code later means switching to the SDK accessor, which every Anthropic SDK has in releases from August 26, 2026 on. One gap applies: the legacy reports `GET /v1/organizations/usage_report/messages` and `GET /v1/organizations/cost_report` are not in the SDKs, so those need raw HTTP.